Between parallel tool executions, a Claude Managed Agents session can go idle for a moment without being done. The same happens while it waits for the client to approve a call with `user.tool_confirmation` or to return a custom tool's output with `user.custom_tool_result`. A loop that exits on any `session.status_idle` event would therefore quit mid-task. The value that separates a wait from a finish is the event's `stop_reason.type`, where `requires_action` means that the client should keep reading.